A solo developer, Ben, has one pending bucket to bring into service with the Claude API and would sooner do it from a terminal than write a program. He is unsure what JSON to send. None is needed. Activate External Storage, the beta method that verifies a pending bucket in the organization's own cloud account and makes it available, is a POST with no body:

```bash
curl https://api.anthropic.com/v1/organizations/external_storage/$EXTERNAL_STORAGE_ID/activate \
    -X POST \
    -H 'Content-Length: 0' \
    -H 'anthropic-version: 2026-10-21' \
    -H 'anthropic-beta: efs-2026-10-01' \
    -H "Authorization: Bearer $ANTHROPIC_API_KEY"
```

Ben sets `EXTERNAL_STORAGE_ID` to the storage's ID, which starts with `estrg_`, and `ANTHROPIC_API_KEY` to his key. Should the storage already be available, active or draining, the command returns it unchanged without any check.